Claude Fable 5 outperformed the Opus models on contract review in the assessment of Jordan Weir, Senior Engineer at the legal AI company Spellbook. "Fable calls out more important issues, and for the issues it calls out, it calls them out far more consistently than any of the other Opus models," Weir said in Anthropic's case study. He added that it has a lower time to first issue. Weir also praised an earlier release, calling Opus 4.6 "absolutely groundbreaking."